The monitoring dashboard for a price comparison assistant reports that every request succeeded, yet shoppers see replies saying that a store's page could not be opened. The developer counts failures by HTTP status code alone.

That method misses failures of the web fetch tool, which lets Claude retrieve content from URLs through the Messages API. When a fetch fails, the Claude API still answers with HTTP 200 and places the error in the response body. Claude receives the error result and continues its turn.

The failure looks like this:

```json
{
  "type": "web_fetch_tool_result",
  "tool_use_id": "srvtoolu_a93jad",
  "content": {
    "type": "web_fetch_tool_result_error",
    "error_code": "url_not_accessible"
  }
}
```

To count failures, the dashboard code should go through the response's content blocks, pick out each `web_fetch_tool_result`, and check whether its inner `content` has type `web_fetch_tool_result_error`. The `error_code` field gives the reason; `url_not_accessible` indicates an HTTP error while fetching.